**Running a Claude Code task without an interactive session**

To get work out of Claude Code from a script, with no interactive session, pass the prompt together with the print flag, written `-p` or `--print`. A simple question such as `claude -p "What does the auth module do?"` prints the answer. When the task involves changing code, list the tools to auto-approve with `--allowedTools`, as this bug fix does for Read, Edit, and Bash:

```bash
claude -p "Find and fix the bug in auth.py" --allowedTools "Read,Edit,Bash"
```